A plant's systems engineer wants the tightest available way to give the Claude for Manufacturing plugin a labor rate. He also needs to know what happens if a colleague records a different number through the setup conversation.

The plugin has two routes for storing a commercial rate: environment variables and the plant's rates file. Environment variables are the stricter route, and a variable wins whenever it is set. The value is available to the running session and is not a file in the repository.

He has seen the mechanism before. `.mcp.json` uses it for a connector's settings, such as `${FUSION_MCP_PORT}`, and a custom connector uses it for its credentials. Once he sets `MFG_LABOR_RATE` in the environment the Claude session runs in, that value prices the job whatever the rates file holds.